Fatima manages her Claude Code plugin's packages with pnpm. Users report that the plugin loads but its server can't find any of its dependencies, and their cached copies have no `node_modules`.

Claude Code skipped its automatic dependency install because of her lockfile. It skips in three lockfile cases:

- **`yarn.lock` or `pnpm-lock.yaml`**: replace it with an npm lockfile. This is Fatima's fix.
- **`bun.lockb`**: Bun's binary lockfile can't be checked, so ship a text `bun.lock` or an npm lockfile.
- **A format Claude Code doesn't read**: an npm lockfile needs a `lockfileVersion` of `2` or `3`, and a `bun.lock` needs a `lockfileVersion` no higher than `2`.

When she generates the replacement `package-lock.json` or `npm-shrinkwrap.json`, she should use npm 7 or later, which writes an accepted `lockfileVersion`.